**Finding the Slack conversation behind a Claude Code token exchange**

A Claude Code session that started in Slack and caused the agent proxy to exchange a token for cloud credentials can be traced to its conversation. For each thread, the Compliance API reports the channel (`channel_id`), workspace (`team_id`), Enterprise Grid organization (`enterprise_id`) and thread timestamp (`thread_ts`). Workspaces that are not part of an Enterprise Grid have an empty `enterprise_id`. An empty `thread_ts` means no thread was recorded, as with a channel-wide session or one predating its thread. Up to 64 such entries appear in `slack_threads` on the `ccr_agent_proxy_anthropic_oidc_token_exchanged` event.